# How to decide tool permissions in code with the Python Agent SDK

The Python Agent SDK (`claude-agent-sdk`) can hand tool permission decisions to a function you write. You pass an async callback as the `can_use_tool` field of `ClaudeAgentOptions` and use those options with `ClaudeSDKClient`.

**1. Import the types.** `PermissionResultAllow`, `PermissionResultDeny` and `ToolPermissionContext` come from `claude_agent_sdk.types`.

**2. Write the handler.** It receives the tool's name, the tool's input as a dict and a `ToolPermissionContext`. It returns either an allow result or a deny result.

**3. Pick an outcome for each call.** Return `PermissionResultDeny` to block the call. Return `PermissionResultAllow` with a modified `updated_input` to rewrite the call, or with the original input to let it through unchanged.

```python
import asyncio
from claude_agent_sdk import ClaudeSDKClient, ClaudeAgentOptions
from claude_agent_sdk.types import (
    PermissionResultAllow,
    PermissionResultDeny,
    ToolPermissionContext,
)


async def custom_permission_handler(
    tool_name: str, input_data: dict, context: ToolPermissionContext
) -> PermissionResultAllow | PermissionResultDeny:
    if tool_name in ["Write", "Edit"] and input_data.get("file_path", "").startswith("/system/"):
        return PermissionResultDeny(
            message="System directory write not allowed", interrupt=True
        )

    if tool_name in ["Write", "Edit"] and "config" in input_data.get("file_path", ""):
        safe_path = f"./sandbox/{input_data['file_path']}"
        return PermissionResultAllow(
            updated_input={**input_data, "file_path": safe_path}
        )

    return PermissionResultAllow(updated_input=input_data)


async def main():
    options = ClaudeAgentOptions(can_use_tool=custom_permission_handler)

    async with ClaudeSDKClient(options=options) as client:
        await client.query("Update the system config file")
        async for message in client.receive_response():
            print(message)


asyncio.run(main())
```

This handler refuses `Write` and `Edit` calls under `/system/`, sends other `Write` and `Edit` calls whose path contains "config" into `./sandbox/`, and approves everything else as is.

**4. Keep gated tools out of `allowed_tools`.** Allow rules approve a call before `can_use_tool` runs. The options above therefore do not list `Write` or `Edit` in `allowed_tools`, which leaves those decisions to the handler.